**Scopes that an OAuth caller can put on a federation rule**

Only two scopes are open to an OAuth caller who configures an Anthropic federation rule: `workspace:developer` and `workspace:inference`. Anything else, `org:admin` for example, cannot be set that way and needs a Console session. The scopes are written in one string with spaces between them. That string is the required `oauth_scope` argument of `anthropic_federation_rule`, the Anthropic Terraform provider resource (public beta) that binds an external OIDC identity to Anthropic.

```terraform
oauth_scope = "workspace:inference"
```